To make a Claude Tag setting inherited again, a caller of the beta Claude Tag API sends that setting as null in an update, which clears it. Omitting it would not achieve this, because a setting absent from the update stays as it was. These semantics are defined by `BetaClaudeTagSettingsUpdate`, the object that lists the settings a request changes.